In a film-location research tool, a lead agent starts helper agents, and the developer has asked only the lead to be quick. Each helper also runs its own stopwatch. Anthropic's elapsed-time technique, measured with a Claude Opus 5.5 team on the Claude API, handles both points differently. This sentence ends the task in the lead's first `user` message and also ends each helper's brief:

```text
Time matters here: do not spend time that can be avoided, and the earlier a correct result is obtained, the better.
```

All agents in the team read the same clock, an elapsed time in whole seconds such as `[elapsed 252s]` added before each request, so one shared timer replaces the stopwatches. One detail matters when comparing transcripts: in Anthropic's measured team runs, a helper's report reached the lead as a separate message after the clock, not inside the last tool result.